`error.details.error_code` is the field in the response body where the Claude API's Remove RBAC Group Member endpoint puts its specific error codes. Three are defined for it: `rbac_group_grants_owner_access`, `rbac_group_owner_access_unconfirmed` and `sandbox_egress_restricted`. These are not the only possible failures, because the endpoint, like any Claude API method, can also return the general HTTP errors. Remove RBAC Group Member takes a User out of an RBAC Group and is available to Claude Enterprise organizations only.